On the first day of a project, a designer at an online cooking-class company hands over mockups of a fully branded meeting screen for the Android app. The lone developer has not yet connected to a single Zoom meeting and wonders whether to begin with those screens.

The Meeting SDK Android Guide in the partner-built Zoom plugin for Claude (GitHub repository anthropics/knowledge-work-plugins) advises a different start. After initializing and authenticating the Zoom Meeting SDK (software development kit), the next step is to get the first successful join in the default UI (user interface). Feature flags/settings and error handling follow. Custom UI comes fourth and carries a condition, in the guide's words: "Move to custom UI only for required UX control."

The developer therefore gets a join working in the default UI first, then settles with the designer whether that control over the user experience is required.